Two educators can hold different values about AI, and the gaps between them can show how a person's context and role influence what they value. Showing a colleague one's AI values in order to compare them, without seeking sign-off, is the stretch goal of the personal AI value document exercise in AI Fluency for K-12 Educators on Claude Academy.